Safe operation of physical devices by AI agents is the purpose of a specification that Anthropic announced as a research preview on Aug 27, 2026. Its scope is lab and manufacturing devices, and the Claude changelog summarizes it as "A shared specification for AI agents to safely operate lab and manufacturing devices." The specification is named the Model Hardware Standard and is shortened to MHS.